The message "No installed connectors found" does not prove that a session has no connectors. According to Anthropic's portfolio-rebalance-review skill, in the Claude for Financial Advisors plugin, that answer can appear while several connectors are live and working, and some clients show the user a card instead of handing back any data. An empty reply consequently leaves the connection status unknown. The tool that behaves this way is `ListConnectors`, and the skill lets Claude use it to account for a gap already found, never to establish a gap.